# Troubleshooting: HTTP 403 with a federated Claude API token

**Symptom.** A workload uses Workload Identity Federation, which exchanges its identity provider's JWT for an Anthropic access token. The exchange works and Messages calls succeed, but another endpoint answers with HTTP 403.

**What to check.** A request outside the token's scope returns 403, and the scope comes from the `oauth_scope` on the federation rule. Its possible values are `workspace:developer`, `workspace:inference`, `workspace:manage_tunnels`, `org:admin` and `flagged_messages:read`. The token exchange response reports the granted value in its `scope` field.

**Case 1: Files or Skills calls fail.** A rule scoped to `workspace:inference` permits only inference endpoints in its workspace: Messages, including streaming and token counting, plus Models and the OpenAI-compatible chat endpoint. It is meant for workloads that call Claude and manage no resources. Files, Skills, and Managed Agents with their sessions fall under `workspace:developer`, which also includes Messages and Models and equals the access of a workspace API key in the same workspace.

**Case 2: Admin API calls fail although the service account is an admin.** The role alone does not grant access. The rule's scope is a ceiling that the token cannot exceed, and effective permissions are the intersection of that scope and the service account's role. A `workspace:developer` rule aimed at an `admin` service account therefore yields Claude API access in the rule's workspace only.

**Fix for case 2.** Use a rule with `org:admin`. The target service account's `organization_role`, either `developer` or `admin`, determines which scopes a rule may grant, and an `org:admin` rule must target an account with `organization_role=admin`.